**During an IAM cleanup we took away the read-only access we gave Anthropic on a Google Cloud project. Now I can't refresh the linked account. What's going on?**

The cleanup removed verification access, the access you granted Anthropic when you linked the project. For an AWS account or a Google Cloud project, you can't refresh the linked account in Anthropic's Verification Portal until you grant that access again.

Your project is still linked, because removing the access doesn't unlink it. On Google Cloud, the access to restore is read-only access to the project's basic details and its IAM policy. On AWS, the equivalent is the role named `AnthropicVerification`. Grant the access again before you retry the refresh.